To see how a newly built MCP (Model Context Protocol) server works with real Claude, a developer opens Settings → Connectors and registers the server's URL there as a custom connector. A server that runs locally is tested the same way, through a Cloudflare tunnel. That procedure comes from the test-and-publish phase of `build-mcp-server`, the entry-point skill in the `mcp-server-dev` plugin that Anthropic publishes in its `claude-plugins-official` repository.